Before running any diagnostics, a developer at a wine distributor opens the tunnel's page in claude.ai and notices there is no **Connect tokens** section. She wonders whether the standard health checks for the link to her cellar-stock MCP server will mean anything.

That detail identifies a research preview tunnel. A tunnel in claude.ai is a research preview tunnel when its page shows a **Beta** badge, shows **Beta token**, or has no **Connect tokens** section. The Claude Enterprise MCP tunnel checks (the connection check, the tool call test, and the search for where a request failed) apply to such a tunnel only on release 3.0.0 or later.

So she needs her release number first. On 3.0.0 or later, she runs the checks as written. On an earlier release, she follows the upgrade from research preview or contacts her Anthropic account team.